**Entra error `AADSTS65001`**

`AADSTS65001` at sign-in to the Microsoft 365 connector in Claude Desktop (Claude for Government) signals missing consent. Either the Microsoft Graph permissions have not been approved for the tenant, or the connector requests a permission that is not listed under the app registration's **API permissions**, so **Grant admin consent** never covered it. A Microsoft consent prompt that appears despite admin consent has the same causes. Confirm that **API permissions** lists everything selected under **Access** on the Config page, plus `User.Read` and `offline_access`. Add any that are missing, then select **Grant admin consent**.